**An SSH host can't be added in Claude Science on WSL**

An SSH host defined only on the Windows side is invisible to the Claude Science app running in Ubuntu under WSL (Windows Subsystem for Linux). The fix is to take two things from Windows, the host's entry in `C:\Users\<you>\.ssh\config` and the matching key file, and copy them to Ubuntu, finishing with `chmod 600` on both. Their destination is Ubuntu's `~/.ssh`, since the app takes its SSH settings from there. This concerns the closed standalone app, with access ending December 16, 2026, or January 8, 2027 for Enterprise.